To see which plugins your marketplaces (plugin catalogs) offer and install one right away, you don't need to leave a Claude Code terminal session. The list of available plugins appears on a tab named **Discover**, and you install from that same tab. You reach it by typing `/plugin` in the session.